**I've maintained a big Lua codebase for years and I'm about to do some cleanup, renaming things and tidying the formatting. How much can Claude Code's Lua plugin help with understanding the project?**

The Lua LSP plugin, which integrates the Lua Language Server with Claude Code, is described in its Claude marketplace listing as letting Claude understand your Lua codebase with full language server capabilities. Those include reference finding, symbol renaming, code formatting and syntax validation. For your cleanup, reference finding shows where a function is used, symbol renaming covers the name changes, code formatting handles the tidying, and syntax validation checks that the code is still well-formed Lua. The listing also cites over 20 supported annotations for documentation.